An application that gives Claude tools through the Messages API needs a signal for when to run one. That signal is a `stop_reason` of `tool_use`: run the requested tool, then return what it produced. A server tool call whose result block is absent from the response is not lost, because a subsequent response completes it. This handling differs for requests with the beta Resumable Messages feature turned on, which follow that feature's own steps.